**Q: What order should I follow to move Claude Code (terminal and VS Code) onto the Enterprise Admin Console for our Claude Desktop 3P organization?**

Check the requirements first, then work in this order:

1. Review the settings already saved in the console.
2. Prepare the connection to your provider or gateway.
3. Move any Claude Code managed settings from developers' computers into the console.
4. Turn on sign-in from Claude Code, for a pilot group if possible. Otherwise, choose a few developers as the pilot.
5. Remove managed settings from pilot computers, or keep them beside the console if you need some.
6. Send pilot developers the sign-in instructions the same day.
7. Check that your settings apply, enable sign-in for everyone else, repeat step 5 on their computers, and send them the instructions.